**A model switch isn't supposed to count as an edit under preserved thinking. So why does my Claude API harness report `system_rerendered` after a fallback?**

The switch alone never fails the prefix check, which verifies that the conversation before a replayed `thinking` block is unchanged. What your harness does around the switch can fail it. If the system prompt or tool list is re-rendered and the new version persists past the switch, that is an edit. Typical culprits are a fallback banner added to `system`, or a prompt keyed to whichever model responded last. Depending on what changed, the pattern is `system_rerendered`, `tool_set_changed` or `tool_schema_changed`. Search for prompts or tool lists that vary with the route, and inspect the pair of requests that follows the switch.